**Three Docker labels and the jobs they do in self-hosted Claude Managed Agents**

When self-hosted Claude Managed Agents runs on one machine under Docker Compose (a stack meant for development, not production), Docker labels let you find the resources that belong to it. Three labels matter in daily use.

`cma-server.sandbox` marks sandbox containers, the containers in which a session's tools run. The filter `docker ps --filter label=cma-server.sandbox` lists them. Ten entries while a tool call hangs means that every worker is taken.

`cma-server.session` sits on each sandbox container and holds the ID of the session behind it:

```bash
docker ps --filter label=cma-server.sandbox --format '{{.Label "cma-server.session"}}'
```

A session that is waiting for a worker has no container yet, so its ID is missing from this output. To free workers, go to the terminal kept for the `ant` CLI, press Ctrl+C to leave the chat, and run `ant beta:sessions archive --session-id <session-id>` for each printed session that you don't use. Reconnect with `ant beta:sessions connect "$SESSION_ID"`. The stuck call completes when a worker takes its session.

`cma-server.project=cma-server` marks the volumes that hold session files. These volumes survive an ordinary shutdown: `docker compose down --remove-orphans` deletes the containers and keeps both the database and the volumes. Permanent erasure takes two commands, database first:

```bash
docker compose down --remove-orphans -v
docker volume rm $(docker volume ls -q --filter label=cma-server.project=cma-server)
```

The value after `project=` is tied to the Compose project name. If you chose your own name, export it as `COMPOSE_PROJECT_NAME` before the first command and write it after `project=` in the second. Skipping these steps can delete another stack's data.